**Q: Once a customer links their Claude organization to our product for billing, how long does that link last, and who can cut it?**

It lasts until someone ends it, and either party can: the customer or you. In Linked billing, a beta feature powered by Claude Platform OAuth, the customer approves your OAuth app a single time. That approval creates what's called a connection, which ties their Claude organization to your app. The connection is what lets them pay for the Claude usage in your product through their own organization.

Since the customer can end it from their side too, don't assume that a connection exists forever. Behavior can also change during the beta.